Every few hours, Kenji's long-running worker loses access to a Model Context Protocol (MCP) server. He wrote his own code that requests an access token from the authorization server, plus a timer meant to fetch a new one before expiry, and the timer keeps misfiring.

That hand-written layer is unnecessary. The official MCP SDKs for TypeScript and Python have built-in support for client credentials authentication, the flow of the OAuth Client Credentials extension in which a program proves its own identity with a client secret or a signed JWT and no user is involved. Both SDKs acquire the token and refresh it automatically. This matters because client credentials tokens typically live shorter than user-delegated ones. Kenji installs `@modelcontextprotocol/client` from npm (the Python equivalent is `pip install mcp`), creates a credentials provider such as `ClientCredentialsProvider`, passes it to the transport as `authProvider`, and deletes his timer.